**Long-context reasoning was the deciding factor when Rogo chose Claude, wasn't it?**

Not according to Rogo. Long-context reasoning was one of two draws, but Head of Product Strib Walker told Anthropic that artifact creation was "the one that most directly tipped the decision." Artifacts here are deliverables such as decks and spreadsheets. Rogo's most recent benchmarks at the time focused specifically on artifact generation in PowerPoint and Excel, since those are the primary formats used in real-world financial analysis and reporting. Walker said Claude showed strong improvements in PowerPoint generation. He did not attach that result to a particular version, though the models he named as integrated into Rogo were Claude Opus 4.7 and Sonnet 4.6.